The Contributor Ladder is the canonical definition of every role in the Model Context Protocol (MCP) project. For each role it sets out the requirements, responsibilities, privileges, advancement process and inactivity policy. It is also where the Member and Community Moderator roles are defined, both of which sit outside the MCP Steering Group of Maintainers, Core Maintainers and Lead Maintainers.